Publishing a fresh key set does not by itself stop a leaked agent identity signing key from working in self-hosted Claude Managed Agents. Any MCP server or gateway that hasn't obtained the new set still trusts the leaked key. Ask each owner for three things in order: fetch or paste the new set at once, verify that no instance retains the leaked key, and revoke every session or credential issued for your tokens. These systems are called receivers.